**Q: Claude Code per-model contract rates: what format, what units?**

Put them in the `overrides` field of `modelPricing`, a key that only managed settings can set (Claude Code v2.1.242 or later). `overrides` is a map: each key is a model ID, such as `claude-sonnet-4-6`, and each value is a rate object for that model. The rate object has five fields:

- `input`
- `output`
- `cacheRead`
- `cacheWrite5m`
- `cacheWrite1h`

Every rate is in US dollars per million tokens and must fall between 0 and 10000, so `"input": 2.4` means $2.40 per million input tokens. You supply these numbers yourself, because Claude Code doesn't read them from your contract or the Claude Console. Versions before v2.1.334 require the legacy `cacheWrite` field in each row.